**Q: Color controls in the design-playground template: what kind?**

Three sliders: hue, saturation and lightness. The design-playground template is the playground skill's guide for visual design playgrounds, the single-file HTML explorers made by the Playground plugin in the GitHub repository anthropics/claude-plugins-official. Its table of control types pairs each kind of design decision with a control, and for colors the entry is "Hue + saturation + lightness sliders". The examples it gives are shadow color and accent color. A user tuning an accent would move those three sliders and watch the live preview, in contrast to a font-family choice, for which the template uses a dropdown.